`anthropic-beta`, `container.skills` and the thinking controls work on Claude Platform on AWS as they do on the Claude API. The `anthropic-beta` header gives access to beta features. The `container.skills` parameter loads pre-built and custom Agent Skills, and the pre-built PowerPoint, Excel, Word and PDF Skills need no extra setup. Adaptive thinking and the effort parameter take the same parameters as on the Claude API. Extended thinking does too, on the models that support it.